**Q: So I gave my Claude Managed Agents session a really clear task, and halfway through it started thrashing around and then quit. The prompt seemed fine to me. What should I look at?**

Check whether the session had everything the task needed. When a tool, credential, data mount or piece of context is missing, the session only finds the gap mid-run, then flails and gives up, however clear the request was.

Reconcile the task against its resources before you create the session:

- Each action in the task maps to a configured tool or MCP server.
- Each MCP server has a credential in a vault, the resource that stores secrets for sessions.
- Each file the task mentions is mounted, and each host it mentions is reachable.

Run this check before the first run.